**Grouping by agent and where the names come from**

One folder per resource kind is not the only arrangement for Claude Managed Agents files. A project can place `agent.md`, `environment.yaml`, `vault.yaml` and `deployment-<name>.yaml` side by side in a directory named after the agent. In `agents/researcher/`, files named for their kind alone take the directory's name, `researcher`. Remember to declare `type: vault` in `vault.yaml`. This `agents/<agent-name>/` layout is supported by `ant apply` in the Anthropic CLI (2.18.0 or later).